Disk space in his home folder is tight, so a platform engineer wants to control where cloned repositories and results land when he evaluates a security reviewer on pull requests. He also wants to watch what happens during a run. The `claudecode.evals.run_eval` command in the GitHub repository anthropics/claude-code-security-review has an option for each wish. `--work-dir PATH` sets the directory where git repositories are cloned and stored, and its default is `~/code/audit`. `--output-dir PATH` sets the directory for results, with a default of `./eval_results`. `--verbose` enables verbose logging that shows detailed progress. Starting from the documented command, where `example/repo#123` is a placeholder PR, he adds the two directory options with his own paths:

```bash
python -m claudecode.evals.run_eval example/repo#123 --verbose
```